Elena, a technical writer, edits documentation in a regular `claude` session while other Claude Code jobs run in the background. Every few minutes she leaves her work to check whether any of them is waiting for an answer.

The footer of her regular session already reports this. For ten seconds after the session opens, it shows the hint `← for agents`. While background sessions wait on her input, the same spot counts them, for example `← 2 agents`, or `← 99+ agents` when more than 99 wait. The count refreshes about every ten seconds while the terminal is focused, and immediately when focus returns.

When a number appears, Elena presses `←` on an empty prompt to open agent view, Claude Code's research-preview screen for background sessions. In screen reader mode, the hint and its counts are hidden.